If a Claude Code self-hosted runner releases a held session even though the host is still touching the `--hold-idle-file` file on schedule, another limit may have taken effect. Possible causes include the hold reaching its cap, set by `--max-hold-min`, and a forced release from `--retire-at`, `--defer-shutdown-max-min`, or `--kill-session-after-min`. A longer hold needs a higher cap in the first case and a later limit in the second. Holds require Claude Code v2.1.311 or newer, within the self-hosted environments public beta for Team and Enterprise plans.